`$updatedAgent->version` is the property that reports the new version after a Claude Managed Agents agent is changed through the Anthropic PHP SDK (1.0.0 or later). The agent object is immutable per version, so an update that changes the agent never edits the version passed in. It produces another one.

```php
$updatedAgent = $client->beta->agents->update(
    $agent->id,
    version: $agent->version,
    system: 'You are a helpful coding agent. Always write tests.',
);
echo "New version: {$updatedAgent->version}\n";
```

Here the system prompt is the field that changes, and the echo line prints the version that the update created.